When a field in a Claude structured outputs response always comes back as `{}`, check whether its object schema lists any keys. Structured outputs constrain Claude to a JSON schema, and an object with no declared keys leaves the empty object as the sole possible result. Such a schema is accepted by the Claude API rather than rejected, so the cause to look for is an empty or missing `properties`.